`GetFile` is the only Files IAM action on Claude Platform on AWS that authorizes two routes: `GET /v1/files/{id}` for metadata and `GET /v1/files/{id}/content` for the content. As a result, read-only access lets a principal download file bytes rather than merely list files. The other three actions have one route apiece. `CreateFile` maps to `POST /v1/files`, `ListFiles` to `GET /v1/files`, and `DeleteFile` to `DELETE /v1/files/{id}`.